The Headless Linux pattern in the Zoom plugin's guide to the Zoom Video SDK covers environments such as Docker or WSL, which have no physical audio devices. Its solution is a virtual audio speaker for receiving audio and a virtual mic for sending it. Both are set on the session context before joining, along with `audioOption.connect = true`. Here `MySpeaker` implements `IZoomVideoSDKVirtualAudioSpeaker` and `MyMic` implements `IZoomVideoSDKVirtualAudioMic`.

```cpp
// Apply before joining
session_context.virtualAudioSpeaker = new MySpeaker();
session_context.virtualAudioMic = new MyMic();
session_context.audioOption.connect = true;
```